**Why automatic reviews stopped on a pull request**

If Code Review, the Claude Ship agent that reviews GitHub pull requests automatically, goes quiet after a repository change, check whether someone merged a policy file. When every changed file in a pull request sits under a directory that has such a file, and no rule for those files names the `claude/code_review` classifier, automatic reviews normally don't run. The file in question is a policy for Claude Approvals, the public beta pull request check for Team and Enterprise plans that reports who still has to approve.